Each background worker in a podcast-hosting service's code checker gets the same generic assistant prompt as the main agent. Nothing in it says the worker owns one narrow job, should test its claims, or has a defined way to finish.

Anthropic's orchestration mode example (Claude API, Python SDK, `claude-opus-5-6`) writes a dedicated system prompt for subagents, the parallel workers in a fan-out:

```python
subagent_system = (
    "You are one agent in a larger parallel fan-out, assigned a single subtask. "
    "Investigate it directly, using bash to check facts rather than guessing, and finish "
    "by calling report_findings exactly once. Return findings, not narration."
)
```

The first sentence sets the role. The remainder gives four instructions: investigate directly, verify facts with the bash tool, finish with a single call to `report_findings`, and skip narration. `report_findings` is the example's custom tool, taking a `summary` and a `findings` array.